**Subject check and connection check (Claude Tag gateways)**

The subject check is work done by your gateway, the service you run between Claude Tag and your internal systems. It applies to every identity token that arrives and confirms that the token belongs to your organization. The connection check is work done by the console. It happens once, at the time you connect the gateway, and confirms that your gateway really performs the subject check. The two differ in who runs them and how often.